Tomás wants Claude to check which screens of his company's logistics app already use a date picker before he draws another one. A teammate told him to add a design add-on first, but his admin manages those and it hasn't been made available. He assumes he has to wait.

He doesn't. The task is a pattern consistency audit in Claude Cowork, where Claude finds existing surfaces that solve a design problem and recommends one to reuse. The Design plugin is a useful starting point for it, because its design-system skills, including `/design-handoff`, are already structured to inventory components and cross-reference where they live. The plugin is optional, though. When an admin manages plugins and it isn't available yet, Tomás skips that step and writes the audit prompt anyway, since the prompt works without the plugin.